**How `/law-student:flashcards` handles `partial`, `wrong` and `don't know`**

The flashcards skill in the law-student plugin of Anthropic's claude-for-legal repository tracks each card in a bucket (new, learning, review or mastered) and adjusts it after the student's self-assessment. A `partial` rating leaves the card in the same bucket and sets the next review at +1 day. A `wrong` or `don't know` rating drops the card one bucket and schedules it for today +4 hours. For `wrong`, the moves are review → learning and learning → new, while new stays new.